The International Rescue Committee's (IRC) Burkina Faso pilot, which produced offline health-data dashboards with Claude, spent most of its time on defining the problem. Kristy Crabtree, the IRC's Global Lead of Technology for Programs, said the IRC really understood the problem Burkina Faso was having and still devoted a majority of its time to that definition work. Defining the problem took a lot more time than developing the dashboard, she said. "The dashboard was the easiest part of that process."